The spreadsheet that Hamza uses to set subscription tiers for his screenplay feedback service has Claude prices typed in from memory, and he no longer trusts them. He also wants to see whether a different model would accept a whole script.

Claude model prices appear on two Claude Platform documentation pages. The Pricing page, `https://platform.claude.com/docs/en/about-claude/pricing.md`, gives current input and output prices per million tokens, which is what the spreadsheet's rate cells need.

The Models Overview page, `https://platform.claude.com/docs/en/about-claude/models/overview.md`, shows pricing next to current model IDs, context windows (how much a model can take in at once) and comparative latency for all Claude models. That view suits his second question, because price and capacity for a long script can be weighed together, and the ID for his code is right there. Both URLs end in `.md` and so return Markdown.